Three spellings exist for the mount path parameter in the SDKs for Claude Managed Agents (beta). The default is `mount_path`, which Python uses. Java and PHP write `mountPath`. C# and Go write `MountPath`. All three name the same optional setting: the location of an uploaded file in the session's sandbox, rooted under `/mnt/session/uploads/`. The Python form looks like this:

```python
{"type": "file", "file_id": "file_def456", "mount_path": "/config.json"}
```